Verifying test reports, documentation and regulatory compliance, KC certification for the Korean market included, took time and slowed products on their way to market at a major Korean home shopping operator. Launches were further delayed by communication bottlenecks between its quality assurance teams and its product partners. Anthropic's enterprise AI transformation guide for retail presents these as the challenge that Lotte Homeshopping deployed Claude to address.